**Troubleshooting a failed settings write in the TypeScript Agent SDK**

When an attempt to persist a setting from a running query is rejected, check three things. First, confirm that the request holds only the permitted key: `"localSettings"` allows `outputStyle` alone and `"userSettings"` allows `effortLevel` alone. Second, check the transport, because a session on a remote transport can't perform the write. Third, make sure the named source is among the session's `settingSources`. Removing a saved key isn't possible through this call at all. These limits belong to `updateSettings()`, the `Query` method in `@anthropic-ai/claude-agent-sdk`.